Backend automation that runs across a whole Zoom account calls for Server-to-Server OAuth, often shortened to S2S, whereas an app that acts on behalf of users calls for User OAuth. Confirming that the grant matches the job is one of the common fixes for Zoom token errors recommended by the Token and Scope Troubleshooting guide, part of the partner-built Zoom plugin for Claude in Anthropic's knowledge-work-plugins repository.